**Q: How do I get rid of one chat? Claude Free.**

Start by opening the conversation you want gone. Its name appears at the top of the screen. Click that name, and a set of options will appear, from which you select "Delete". The steps are the same across Claude's consumer products, such as Claude Free, Pro and Max. Take care with the choice, because "Rename" is offered in the same place and changes the conversation's title instead of removing it. Commercial products such as Claude for Work and the Anthropic API have separate documentation.